For Claude Duet to pay for something on a person's behalf, it can draw on a connected wallet once that person approves the purchase. The wallet is Shop Pay, which belongs to Shopify. A Pro or Max subscriber in the US who has the Claude Duet research preview links a Shop Pay account inside Claude Duet, and from then on approved purchases can be paid for there.